Two failures land in Beatriz's inbox on the same morning. One comes from a teammate's Claude Code cloud session and the other from a cloud scheduled task. Both show status `403`, so she nearly merges the reports.

In a Claude Code cloud session or cloud scheduled task, the text that accompanies the `403` decides which problem it is:

- `403` with `x-deny-reason: host_not_allowed` is a network error.
- `403` with `Access restricted by network policy. Contact IT Administrator.` is a case of blocked Claude API calls.

Beatriz handles the first through Claude Code's network troubleshooting and the second through the fix for blocked Claude API calls. One exception applies to the second: behind a self-hosted Agent Proxy, the relevant guidance is the one on Claude API errors for programs in a session.